Noor's helpdesk is fielding tickets: connection settings sent from the company's bootstrap server, which returns configuration to the app, do nothing until each employee approves them.

This is the "Consent required" label in Claude Desktop on 3P. It covers these keys, among others:

- `inferenceVertexCredentialsFile`
- `inferenceAnthropicGoogleCloudProjectId`
- `inferenceAnthropicGoogleCloudWorkspaceId`
- `inferenceFoundryResource`
- `inferenceFoundryBaseUrl`
- `inferenceFoundryTenantId`
- `inferenceFoundryClientId`

A value that a bootstrap server delivers for one of them applies only after the user approves it, unless machine-scoped device management set that server's address. The `trustBootstrapDelivery` key overrides that default. To remove the approval step, Noor can set the server's address through machine-scoped device management, use `trustBootstrapDelivery`, or move the values elsewhere: a value set in an MDM profile, the local configuration file or the Enterprise Admin Console needs no approval.